**Hosted image, TypeScript, Claude API. What's the block shape?**

Put an image block with a `url` source in the user message's `content` array, then follow it with a text block holding the instruction. The outer `type` is `"image"`. The inner `source.type` is `"url"`, and the address itself goes in `source.url`. With `client` as an `Anthropic` instance from the Claude API TypeScript SDK (`@anthropic-ai/sdk`), the full call is:

```typescript
const response = await client.messages.create({
  model: "claude-opus-5-6",
  max_tokens: 16000,
  messages: [
    {
      role: "user",
      content: [
        { type: "image", source: { type: "url", url: "https://example.com/image.png" } },
        { type: "text", text: "Describe this image" },
      ],
    },
  ],
});
```

Your code passes only the address, with no step to read or encode the file.